**What goes in the prompt and what goes in the schema?**

*First extraction project here. With Claude's structured outputs, do I spell out every field I want in the prompt? And where does the document itself go?*

Put the document in the user message behind a brief instruction, and let the schema define the fields. Structured outputs make Claude's response follow the JSON schema sent with the request. In the Python SDK, a Pydantic model supplies that schema:

```python
import anthropic
from pydantic import BaseModel


class Invoice(BaseModel):
    customer_name: str
    total_amount: float


client = anthropic.Anthropic()
invoice_text = "Customer: Acme Corp, Total: $500.00"

response = client.messages.parse(
    model="claude-opus-5-6",
    max_tokens=4096,
    output_format=Invoice,
    messages=[
        {"role": "user", "content": f"Extract invoice data from: {invoice_text}"}
    ],
)
```

Here the instruction says only "Extract invoice data from:" and lists no fields. The names `customer_name` and `total_amount` come from the `Invoice` model.